**Lab exercise: a Gradle program that calls Claude, written without a reflection detour**

In this exercise you send one question to Claude Opus 5.6 with the Anthropic Java SDK and practise finding SDK names cheaply.

**Task 1.** Declare the dependency in your Gradle build:

```groovy
implementation("com.anthropic:anthropic-java:3.24.0")
```

**Task 2.** Suppose you have forgotten the name of the request class. List the contents of the SDK's core jar and filter them, ignoring case, with `jar tf <anthropic-java-core jar> | grep -i <term>`. Once you have a full class name, inspect it with `javap -classpath <jar> com.anthropic.models....`, completing the name after `models`.

A separate reflection program that enumerates members is ruled out. It has to be compiled and run, and in many environments the slow first build gets backgrounded, which traps you in a polling loop.

**Task 3.** Write the call. `MessageCreateParams` exists in both a beta and a non-beta package, and `client.messages()` needs the one in `com.anthropic.models.messages`. The variable `client` is an `AnthropicClient` created with `AnthropicOkHttpClient.fromEnv()`.

```java
import com.anthropic.models.messages.MessageCreateParams;
import com.anthropic.models.messages.Message;

MessageCreateParams params = MessageCreateParams.builder()
    .model("claude-opus-5-6")
    .maxTokens(16000L)
    .addUserMessage("What is the capital of France?")
    .build();

Message response = client.messages().create(params);
```

**Task 4.** Print the answer. A `Message` holds content blocks, so stream them and keep those that are text:

```java
response.content().stream()
    .flatMap(block -> block.text().stream())
    .forEach(textBlock -> System.out.println(textBlock.text()));
```

**Task 5.** Compile. If you guessed a member name wrongly, the error `cannot find symbol` points to it. Look that one name up with `javap`, correct it and build again.